In an agent loop that uses async tools on the Claude Messages API, `stop_reason` `end_turn` is not enough of a reason to exit. Async tools let the application mark a slow call as `"running"` and send its result later, and Claude can end its turn before that result exists. A loop that quits at that point never delivers the call's result. The loop should therefore also check the application's own record of running calls and continue until none is left running.